Having Claude write code instead of issuing tool calls gave promising results with more capable models, though a Claude customer case study describes these as early experiments. The team running them had already split workflow creation among specialized agents, each responsible for a different part of the job, and had tuned its prompts closely to Claude Sonnet 4.5. This multi-agent design is how n8n's AI Workflow Builder evolved once it had launched.